**Do we actually need chat and session tags, or are project tags enough for splitting our Claude Enterprise bill across departments?**

That depends on where the work happens and what you want counted. Chat and session tags label chats and Claude Code and Cowork sessions that aren't in a claude.ai project. They fit when you charge costs back to departments or clients and part of their work happens outside projects, because a Usage and Cost Analytics API report can then count that work together with project work.

If you want only project tags counted, use a report by project tag instead. Keep in mind that reports including chat and session tags are in beta for eligible Claude Enterprise organizations.